A role from a different AWS account cannot serve as the `execution_identity` of a Claude Managed Agents agent on Claude Platform on AWS; it must be in the same account. The principal doing the assignment also needs explicit permission on that role, and none of the managed policies supplies it. Anyone setting up an agent for scheduled deployments (beta), whose runs create sessions as this role, should confirm that the principal holds that permission, `iam:PassRole`.